**Q: A teammate claims that moving 25 tokens in our prompt could cut the bill several times over. Sounds exaggerated. Is there evidence?**

There is, when prompt caching is on. On August 18, 2026, Anthropic ran a 20-issue triage job on Claude Sonnet 5 with the 5-minute cache, placing the same 25-token status line in two positions, three runs each.

At the front of the system prompt, runs cost $4.12 to $4.47 USD, averaging $4.24 USD, and read nothing from the cache. At the end of the newest user turn, after the last cache breakpoint (the last point in the prompt marked for caching), runs cost $0.55 to $0.61 USD, averaging $0.59 USD. The two ranges are far apart, with the averages differing by roughly seven times.